A developer for an online furniture shop keeps product photos on a web server. He wants Claude to look at a sofa picture, and he is hunting for the field where his tool can put the photo's address.

That field doesn't exist. In a Claude Agent SDK custom tool result, an image block carries the picture's bytes inline, encoded as base64, and has no URL field. For an image hosted at a URL, the handler does three steps itself, in Python or TypeScript:

1. Fetch the URL.
2. Read the bytes of the response.
3. Base64-encode those bytes before returning.

The encoded string goes in the block's `data` field as raw base64 without a `data:image/...;base64,` prefix, next to `type` set to `"image"` and the required `mimeType`, such as `image/jpeg`.